The 3-statement-model skill's SEC filings reference, in Anthropic's anthropics/financial-services repository, maps the Consolidated Statements of Operations of a 10-K or 10-Q onto a model's income statement. Net revenues or Net sales becomes Revenue, and Cost of goods sold becomes COGS. Selling, general and administrative becomes SG&A, while Depreciation and amortization becomes D&A. "Interest expense, net" goes to Interest Expense, Income tax expense goes to Taxes, and Net income goes to Net Income.